**`strictKnownMarketplaces` and sec-default's id exemption**

`strictKnownMarketplaces` is a Claude Code managed setting that closes a gap in the sec-default mod's `tool.register` hold by allowing no other marketplace source. The mod lets a `user`-tier plugin keep its name when its id, `<name>@<marketplace>`, is one that managed `enabledPlugins` turn on. A person who registers a marketplace of their own under the organization's marketplace name gets an equal id, and with it the exemption. That exemption gives the plugin what every plugin had before the hold existed.